**Q: What state does an MCP client in Rust have to hold on to between queries? I keep adding fields and want to compare with a reference design.**

The Rust client in the Model Context Protocol (MCP) client tutorial gets by with four fields:

```rust
struct MCPClient {
    http: reqwest::Client,
    session: Option<RunningService<RoleClient, ClientConfig>>,
    tools: Vec<ToolDefinition>,
    output_schemas: HashMap<String, Validator>,
}
```

`http` is the `reqwest` client used for Anthropic's Messages API. `session` is the active MCP session, built from types in `rmcp` (the Rust MCP SDK) and `None` until a server is connected. `tools` lists the server's tools in Messages API form, each as a `ToolDefinition`. `output_schemas` maps a tool name to a compiled `jsonschema` `Validator`, with an entry only for tools that declare an `outputSchema`.